**Inherited a codebase that sends `files-api-2025-04-14`. Is it load-bearing?**

*The previous developer left a comment saying Claude file requests fail without it. Still true?*

That comment is out of date. `files-api-2025-04-14` was the beta header of the Claude Files API, which is now out of beta and no longer requires it. Requests that still send it keep working, but they receive the old beta response shapes. Check the code that parses those responses before you delete the header, since it may have been written for the old shapes. One files call does need a different beta value: filtering `files.list` by `scope_id`, to list a Managed Agents session's files, requires `managed-agents-2026-04-01`, and the Anthropic SDK's `client.beta.files` does not add it for you.